**When would I find out that my agent and advisor models don't go together in Claude Managed Agents? I figured it would blow up mid-session, at the first consultation.**

You find out earlier. The Managed Agents beta validates the pairing when the agent is saved, and an invalid combination returns a 400 at that point.

Two conditions are checked for the advisor, the model your primary thread consults mid-turn. First, the advisor model must meet a minimum capability bar. Second, the agent's own model must not be more capable than its advisor; equals can pair.

The valid combinations mirror the executor-advisor table of the Messages API advisor tool (`advisor_20260301`), with the agent's model in the executor position. An agent on `claude-sonnet-5-6` advised by `claude-opus-5-6` is one valid pair.